**I've looked everywhere for the switch that stops the security-related location check on my Claude Pro account. Am I missing it?**

You aren't missing anything, because that switch doesn't exist. In Claude's consumer products, such as Free, Pro and Max, the country/region-level location inference for platform security and anti-abuse is mandatory. Anthropic's stated reason is that it is necessary to protect its users and its business, so it cannot be toggled off. The location control you will find in the privacy dashboard covers something else: the optional use of location data to enhance features like web search. For more detail on the mandatory use, read Anthropic's Privacy Policy.